**`Anthropic::Beta::BetaSkill` and `BetaContainerSkill` in the Ruby SDK**

`Anthropic::Beta::BetaSkill` changed meaning in version 1.67.0 (2026-08-27) of the Anthropic Ruby SDK. It used to be the beta Messages class for a container skill reference, which holds `skill_id`, `type` and `version`. That class was renamed `Anthropic::Beta::BetaContainerSkill`. The name `BetaSkill` passed to the Skill object that `client.beta.skills.create`, `retrieve` and `list` return, taking over from `SkillCreateResponse`, `SkillRetrieveResponse` and `SkillListResponse`.

```ruby
Anthropic::Beta::BetaContainerSkill  # skill_id, type, version
Anthropic::Beta::BetaSkill           # Skill object from create / retrieve / list
```